**Q: A colleague who knows MCP well offered to "sponsor" my SEP. Can anyone do that, and what would it involve?**

Only if your colleague is a Core Maintainer or a Maintainer. SEP-1850, accepted on 2025-11-28, defined a Sponsor for a Model Context Protocol (MCP) proposal, or SEP, as someone in one of those two roles who champions the SEP through the review process.

On the review side, the sponsor reads the proposal and gives constructive feedback, requests changes based on what the community says, and ensures that quality standards are met before the proposal advances. The role also covers managing the SEP's status, starting formal review and tracking implementation progress. Potential sponsors are listed in `MAINTAINERS.md` in the MCP specification repository.